**Q: We run an MCP tunnel on Claude Enterprise and its token expires soon. If I overwrite the stored token, will the running tunnel pick it up?**

Overwriting the stored value isn't enough. The tunnel client, the part of your tunnel stack that connects to Anthropic, reads its connect token at startup. A client that is still running on the old token disconnects soon after that token expires.

Replacement has a fixed order. First, move each install of the tunnel to a new connect token, so that its tunnel clients start with the new value. An Owner revokes the old token only after every install has switched. Tunnels from the research preview need the "Upgrading from research preview" guidance read first.